**Self-operated issuers in Workload Identity Federation**

A self-operated issuer is an identity provider that you run or configure yourself for Claude Platform's Workload Identity Federation. Examples include a self-managed Kubernetes cluster, a SPIRE OIDC discovery provider, and an Okta custom authorization server with a configured rotation schedule. Its operator should confirm that the rotation policy publishes new signing keys ahead of first use. Managed identity providers typically take care of this on their own.